Priya, a junior developer, wants her coding assistant to teach her as it works, both by handing her pieces to write and by explaining its own choices. She would rather not assemble two separate setups to get that.

Anthropic's Learning Style Plugin covers both. It lives in the folder `plugins/learning-output-style` of the `claude-plugins-official` GitHub repository, the home of Anthropic's own plugins and of the marketplace of that name for Claude Code. The plugin combines the unshipped Learning output style with explanatory functionality. It delivers the combination as a SessionStart hook, which adds instructions automatically at the start of each session. Those instructions encourage Claude to request meaningful code contributions from Priya at decision points and to give her educational insights about implementation choices. The README warns that the additional instructions carry a token cost.